**`fileCheckpointingEnabled` in the `/config` menu**

The Claude Code setting `fileCheckpointingEnabled`, which controls whether Claude Code snapshots the files Claude edits so `/rewind` can restore them, has a different label in the `/config` menu. There it appears as **Rewind code (checkpoints)**. Toggling that row writes the `fileCheckpointingEnabled` key to your user settings, the file at `~/.claude/settings.json`, so you can change it without editing JSON by hand.